Modern Web Guidance, a Claude marketplace plugin for coding agents, supports questions about individual modern web features. Its listing gives five examples: View Transitions, Container Queries, Popover API, Anchor Positioning and scroll-driven animations. When a user asks about a feature like these, the agent consults the latest standards-based patterns.